One call and 8.61 seconds against four calls and 16.37 seconds: that was the gap between a task where the calculator tool took the first expression and a task where syntax errors forced retries. The faster one asked for the energy of a 550 nanometer photon, and the slower one asked for the larger root of 3x² - 7x + 2 = 0. Both were marked correct. The numbers appeared in the sample evaluation report of the Claude Cookbook's "Tool evaluation" recipe (September 2025), which sets its agent model to `claude-sonnet-4-6`.